**Troubleshooting: `ant` isn't using Claude Models on Google Cloud (Anthropic managed)**

*Symptom.* You meant the `ant` CLI to reach the Anthropic-operated Claude API through your Google Cloud project, but `ant auth status` doesn't report `Google Cloud` as the active credential. That command is the check for this setup, so rerun it after each fix below.

*Cause 1: only the generic project variable is set.* `GOOGLE_CLOUD_PROJECT` by itself does not switch `ant` to this platform. The switch happens when you set the platform's own project, workspace ID or location, through a variable such as `ANTHROPIC_GOOGLE_CLOUD_PROJECT` or a flag such as `--google-cloud-project`.

*Cause 2: another credential takes precedence.* An Anthropic API key, auth token, profile or Anthropic Workload Identity Federation variable outranks the Google Cloud settings. Clear all of them:

```bash
unset ANTHROPIC_API_KEY ANTHROPIC_AUTH_TOKEN ANTHROPIC_PROFILE
unset ANTHROPIC_FEDERATION_RULE_ID ANTHROPIC_ORGANIZATION_ID \
      ANTHROPIC_SERVICE_ACCOUNT_ID ANTHROPIC_IDENTITY_TOKEN \
      ANTHROPIC_IDENTITY_TOKEN_FILE
ant auth status
```

Three flags win in the same way, so remove `--profile`, `--api-key-stdin` and `--auth-token-stdin` from commands and scripts.

*Cause 3: the CLI is too old.* Releases before 1.39.0 pay no attention to the Google Cloud settings, and their requests may go to the Claude API. Upgrade to the latest `ant`, 1.43.0 or later.

*A fix that won't help.* Running `ant auth login` does nothing for this platform. Sign-in is done with `gcloud auth application-default login`.